**Simulator tools that reach the Mac's network and home folder**

One feature of Code in Claude Desktop on 3P (third-party) can open home folder files, use the Mac's own network and execute a project's scripts during builds. Setting `allowedEgressHosts`, `allowedWorkspaceFolders` or `blockReadsOutsideWorkingDirectories` does not restrain it. The feature is Claude's set of iOS Simulator tools, which need macOS 15 or later with Xcode and are shown through the managed key `iosSimulatorEnabled`.